Four certificate tasks arise in a typical install of a Claude Enterprise MCP (Model Context Protocol) tunnel. The proxy, `mcp-proxy`, needs a server certificate. A certificate authority (CA) has to exist to sign it. That CA must be registered with the tunnel, because Anthropic relies on it to verify the certificate. Finally, the certificate has to be renewed, which scheduled runs take care of. All four fall to one part of the tunnel stack, the setup component named `setup`.